A currency-rounding bug in an invoicing app produced a disagreement. The stronger reviewing model warned about an edge case, while the Claude Haiku 4.5 agent's own test passed. The developer needs instructions for such conflicts.

In the beta advisor tool (`advisor_20260301`), Haiku is the executor and the reviewer is the advisor. Anthropic's alternative system prompt for Haiku on predominantly coding or write-task workloads tells the executor to give the advice serious weight. It should adapt when a recommended step fails empirically or when primary-source evidence, such as a file's contents, contradicts a specific claim. A passing self-test does not show that the advice is wrong. It suggests the test misses what the advice is checking.

When data already retrieved points the other way, the executor is told not to switch silently but to raise the conflict in one more call:

```text
I found X, you suggest Y, which constraint breaks the tie?
```